Dana runs operations at a small architecture firm. Each morning she copies text from shared folders, team chat and the office calendar into an AI application so that it can help her plan the day. She wants the application to reach those systems itself.

Model Context Protocol (MCP) servers fit this need. An MCP server is a program that exposes specific capabilities to AI applications through standardized protocol interfaces. Common kinds line up with Dana's copying: a file system server gives access to documents, a Slack server covers team communication, and a calendar server handles scheduling. Two other common examples are database servers, for data queries, and GitHub servers, for code management.

Her first step is to list each system she copies from and match it to the kind of MCP server that exposes it.